Allowing one domain and blocking another for a Claude Tag Bundle became a job that code could do on December 22, 2026. The capability opened as a beta for Claude Enterprise organizations. Requests must carry the beta header `experimental-claude-tag-2026-10-21`, and any existing Enterprise Admin API key whose scopes include `write:claude_tag` is enough to make the change. The interface that handles these domain edits is the Claude Tag API.